**What's an "operator service account"?**

It's the non-human account, living in your own Claude organization, that your app's back end acts as when it sends customers' Claude API requests under Linked billing. Linked billing is the beta Claude Platform OAuth feature through which customers pay for Claude usage in your product from their own Claude organization.

The account matters because no other account can bill linked customers, so requests that a customer should pay for have to be sent as it. One credential is treated as equivalent: a customer's own OAuth access token counts as the operator service account, but a request made with it can bill that customer and nobody else.